Someone who wants to export vulnerability data from Rapid7 InsightVM and examine it with SQL queries can find a plugin for that job in the Claude marketplace. The plugin's one-line summary reads "Export and analyze Rapid7 InsightVM vulnerability data via SQL queries", and it is listed under the name Rapid7 Bulk Export.